**Inspecting and adjusting requests in a Ruby tool loop**

Two needs come up while an automatic tool conversation runs: finding out what was sent to get the reply in hand, and changing a value such as `max_tokens` before the following request goes out. The Anthropic Ruby SDK's beta tool runner (`client.beta.messages.tool_runner`) serves both through one accessor, `#params`. Edits to `system_` or `tools` are the exception and require `thread: false`.

```ruby
runner.params.update(max_tokens: 9999)
```